**Q: If DocuSign is down, I assume job-post-builder skips the review and just emails the offer letter so nothing gets held up?**

It does fall back to email, but the review stays. When DocuSign is unavailable or the browser flow fails at any step, the job-post-builder skill in Anthropic's Small Business plugin tells Claude to draft an email through the connected mail connector, either Gmail or Microsoft 365. The offer letter is attached, along with a note to upload it to DocuSign manually. Claude must show you the draft before sending. In the skill's words, the fallback "does not lower the approval bar; it is the same gate reached a different way."